The Atlassian connector is listed in the Claude marketplace at claude.com/marketplace/plugins/atlassian-connector. It lets a person search, read and update Jira, Confluence, Bitbucket, Loom and other Atlassian apps from within Claude. Access follows the existing Atlassian permissions of the person using it, so Claude works in those apps under the same rights that the user already holds there.